**Q: How do I make Claude quit generating when it writes a marker like "END", and how do I tell afterward whether that's why it stopped?**

Add `stop_sequences` to the `params` of your Message Batch request. It is an optional array of custom strings that cause the model to stop generating:

```json
"stop_sequences": ["END"]
```

To see what happened, read two fields of the response. If the model encountered one of your strings, `stop_reason` is `"stop_sequence"`, and the response's `stop_sequence` value contains the string that matched, which tells you which entry triggered the stop when the array has several. If the model instead completed its turn naturally, `stop_reason` is `"end_turn"`.